Running on AWS does not by itself tell a developer which Claude Sonnet 5.6 model ID to use, since the two AWS offerings differ. Claude Platform on AWS takes plain `claude-sonnet-5-6`, the string that also works on the Claude API, on Microsoft Foundry, and on both the Anthropic-managed and Google-managed variants of Claude Models on Google Cloud. The longer form `global.anthropic.claude-sonnet-5-6`, meant for `bedrock-runtime`, belongs to just one of the platforms: Amazon Bedrock.